The `thinking-binding-controls-2026-08-01` beta header turns on reporting of dropped thinking blocks in Claude API responses. Each dropped block appears in a top-level array named `input_transformations`. Two situations fill it for Claude Fable 5.2 and Claude Mythos 5.2 conversations: blocks removed because `thinking.block_binding.prefix_mismatch_behavior` is `"drop_block"` and earlier content changed, and blocks that a model can't read after a model switch. Java and PHP spell the field `inputTransformations`, while C# and Go spell it `InputTransformations`.